**How to Mark Up an arXiv Paper with the PDF Viewer Plugin**

These steps use the PDF Viewer plugin from Anthropic's anthropics/knowledge-work-plugins repository to annotate a research paper and save the result.

1. **Check the requirements.** The plugin needs Node.js 18 or later (its README writes this as Node.js >= 18). Because an arXiv paper is a remote PDF, the machine also needs internet access.

2. **Pick the right link.** An arXiv `/abs/` URL works as it is, since the plugin converts such URLs to the PDF automatically. For other hosts such as bioRxiv, Zenodo or OSF, any direct HTTPS PDF URL is supported, but it must be the PDF link and not the landing page. A paper already saved to disk can be opened by its file path in the working directory.

3. **Open the paper** in the interactive viewer with this slash command:

```
/pdf-viewer:open
```

4. **Annotate it together with Claude:**

```
/pdf-viewer:annotate
```

This command walks through the document collaboratively. Claude proposes and applies markup, namely highlights, notes and stamps, one section at a time, and you review each batch in the viewer.

5. **Add a stamp if the copy needs a status label.** A stamp is a label placed on the PDF. The plugin's README gives APPROVED, DRAFT and CONFIDENTIAL as examples, and any custom label is also allowed.

6. **Save the result.** Export the annotated PDF by downloading it from the viewer toolbar.